**Q: We already have usage numbers for our AI tools, but I think we should also be surveying people every quarter. Does that match Anthropic's advice?**

A: It matches. Anthropic's Enterprise AI Transformation Guide recommends feedback loops that capture qualitative insights alongside quantitative metrics, and it specifically says to survey users quarterly. The surveys should ask about three things: what's working, what's frustrating, and what capabilities users wish existed. According to the guide, the answers reveal where to double down on successful patterns. They also show which approaches need course correction before they scale into enterprise-wide problems.